Lena's onboarding assistant for a furniture manufacturer should answer questions from the company wiki, which sits behind a private MCP server with no public address. She builds on Claude Models on Google Cloud (Anthropic managed) and guesses that running the agent's tools inside the company network will bring the server within reach.

In Claude Managed Agents (beta), Anthropic connects to an agent's MCP servers. The worker of a self-hosted sandbox, the program that executes bash and file tool calls on your machines, does not. The way to reach a private server is an MCP tunnel, which is in research preview and needs an access request. Tunnels are available only on the Claude API, where they work with a cloud environment or a self-hosted sandbox. Neither Lena's platform nor Claude Platform on AWS has them, so using a tunnel means building on the Claude API.